**Half an answer, then a refusal with no token**

Text has been streaming from the Claude API, and then the response stops with a refusal that carries no credit token. No SDK retries this one, so the caller receives it in all seven supported languages: Python, Go, PHP, TypeScript, C#, Java, and Ruby. Had the refusal included a credit token, the value that accompanies a retry, each of the seven would have retried it. Both rules come from the client-side refusal fallback middleware (beta), named `BetaRefusalFallbackMiddleware` in Python.